**Q: Can I just pipe the raw logs from our Claude Enterprise MCP tunnel into a file and forward it to Anthropic as is?**

Read the lines before you send them. Logs from an MCP tunnel install can hold sensitive data, so the review comes first, and sharing with your Anthropic account team comes after it. That applies to whichever log lines you plan to send, such as those from the tunnel client (the component that connects to Anthropic's tunnel endpoints) or from the proxy (the component that passes requests on to your MCP servers). Escalating is the step to take once a documented fix hasn't worked, and the reviewed log lines are one part of what the account team needs from you.